A video game publisher's attorney gets a worried message from the studio head. A rival's new release has a similar title and familiar-looking character art, and a former employee now works there. The studio head wants to know whether the company is being ripped off.

The `infringement-triage` skill in IP Legal, an intellectual property (IP) plugin in the Claude marketplace, fits this question. It is used when assessing whether someone is infringing the user's IP, and it works across four kinds of rights: trademark, copyright, patent and trade secret. That breadth helps here, since the title, the art and the departed employee may raise different issues.

The skill produces a flag list with the factors cutting each way, so the attorney sees points for and against infringement. It is not a finding, and the attorney should not present it to the studio head as a determination that infringement occurred.